**Getting an accepted SEP into the March 30, 2027 MCP release**

Acceptance alone does not put a Specification Enhancement Proposal (SEP) into the Model Context Protocol (MCP) specification release targeted for March 30, 2027. A proposal that was already accepted stays accepted, yet it ships in that release only if it has reached Final and been merged by a cutoff 2.5 months ahead of release day. Core Maintainer review for the release ends on the same date. MCP calls this cutoff the soft freeze date.